**I've got `ant` flags and output formats down. What should I read next?**

*Two things are coming up: keeping agent definitions in version control, and running the CLI on a server with no screen, against more than one workspace.*

Those map to two parts of the `ant` CLI documentation. "CLI scripting and automation" handles the first: it covers version control for API resources, scripting patterns, and using the CLI from Claude Code. "CLI authentication options" handles the second: it covers API keys, headless hosts, multiple workspaces and named profiles. A named profile is what the global `--profile` flag selects for a command. For details of a single endpoint, such as its parameters, request fields or response schema, go to the Claude API reference.